Hassan, an IT administrator at a publishing house, onboards new editors with a zip file and a checklist: agent instructions, two servers, a helper subagent, and a settings file. He would like a standard one-step install for the whole set and wonders whether the Model Context Protocol (MCP) group working on agent instructions will define it.

It will not. The Skills Over MCP Working Group covers how agent skills (rich, structured instructions for agent workflows) are discovered, distributed, and consumed through MCP. Plugin or bundle packaging is out of its scope. That term means installable bundles that combine skills, servers, subagents, and configuration as a single artifact, which is what Hassan's zip file imitates. Use cases did surface the need, but it belongs to a broader packaging effort. Only the skills part of his setup falls within this group's work.